**Q: Is it true that n8n's AI Workflow Builder produces a workflow in about three minutes?**

Yes, for the first generation. The Claude customer case study on n8n reports that the first generation of a workflow in the Claude-powered AI Workflow Builder typically takes three minutes, compared with the usual 10-30 minutes to build one manually. Users describe what they want to automate in a chat interface, and Claude assembles the workflow. The three-minute number is a typical time for that first version, not for a finished result, since engineers still handle the final refinements.